**Q: Where can Claude Code actually run my code? I assumed it was only ever my laptop.**

Your own machine is the default, but it is one of four options. Claude Code has four execution environments, meaning the machine where Claude edits files and runs commands, and they differ in where your code executes:

- **Local**: code runs on your machine.
- **Cloud**: code runs on Anthropic-managed VMs, or on self-hosted environments that your organization operates.
- **SSH**: code runs on a remote machine that you can log in to over SSH, and you work from the desktop app.
- **Remote Control**: code runs on your machine, and you control it from a browser.

Local and Remote Control keep execution on your computer, while Cloud and SSH move it elsewhere.